A retired carpenter who now sells birdhouses has added a website plugin to Claude, but he is staring at the chat box unsure what to type first.

The plugin is Instant Website by WeInc, from the Claude marketplace, and its listing offers four starter prompts: "Make me a website", "Website in seconds", "Put my business online" and "Change my website". For a first site, he can type "Make me a website" and tell Claude what he does. Claude writes the words from his description, and a private preview appears in the chat, with nothing going public until he says yes. Later, when he wants new hours or a different headline, "Change my website" is the starter that fits.